Setting `max_characters` in the configuration of Claude's text editor tool (version `text_editor_20250728` or later) gives the developer's code a duty. When that code runs a `view` command, it reads the file, truncates the contents to the configured length, and then returns them to Claude in a `tool_result` content block. With `"max_characters": 10000`, for instance, the application cuts a longer file to 10000 characters.